**"I shared it with you yesterday"**

Wei's manager says she shared a Claude project with him, but when he opens his list he sees only the ones he made himself. He is about to ask her to send it again.

The project is probably under a different tab. The Projects page in Claude, at claude.ai/projects, is divided into three:

- **Your projects** lists the projects the user created.
- **Organization** lists projects that other members have shared with the organization.
- **Shared with you** is the third tab.

Wei was looking only at "Your projects," which would not list something his manager created. Whenever a project seems to be missing, all three tabs should be checked, so he opens "Shared with you" and "Organization" next. Sharing projects within an organization is available on Team and Enterprise plans unless an admin has turned it off.